Opaque, applied to paging values in Anthropic's Compliance API, means that a client stores and resends them without reading their contents. The term covers cursors (`first_id` and `last_id`, resent as `before_id` and `after_id`) and page tokens (`next_page`, resent as `page`). Their internal format is not stable. They must be passed back unchanged, and any code that parses them will break without notice.